A `PreToolUse` hook in the Enterprise Admin Console JSON runs a program before Claude uses a matching tool in Claude Code (2.1.336 or later). This one matches the Write, Edit, and NotebookEdit tools, and `"onFailure": "block"` blocks the change if the program fails:

```json
{
  "hooks": {
    "PreToolUse": [
      {
        "matcher": "Write|Edit|NotebookEdit",
        "hooks": [
          {
            "type": "command",
            "command": "/opt/corp/bin/license-scan",
            "args": ["--stdin"],
            "onFailure": "block"
          }
        ]
      }
    ]
  }
}
```